**Recent versions of a live memory**

The recent versions of a live memory, meaning one that hasn't been deleted from its Claude Managed Agents memory store (beta), are always kept, however old they are. This is the exception to the usual rule that a memory version, an immutable `memver_...` snapshot, is kept for 30 days after it's written. As a result, a memory that seldom changes might hold history reaching back beyond 30 days.